**Which setting turns off the host AWS profile sign-in for SSH sessions in Claude Desktop? We use Amazon Bedrock and I want it disabled before we roll out the update.**

No such setting exists. From Claude Desktop 7.37095.0, the Claude Code engine in an SSH remote session on Amazon Bedrock signs in with the AWS profile on the host that has the name you configured. This behavior has no configuration key of its own, and it applies to every Linux or macOS host that `sshHostAllowlist` allows.

Check your existing hosts before you update Claude Desktop. If a profile with the configured name (the value of `inferenceBedrockProfile`) is already on a host, it's used as it is, so review any such profile first.